**Worked example: pricing requests to Claude Haiku 5.5**

Anthropic prices Claude Haiku 5.5 per million tokens, the units of text that a model reads and writes. The rate depends on the length of the prompt.

| Prompt length | Input, per million tokens | Output, per million tokens |
|---|---|---|
| Under 100K tokens | $0.10 | $0.50 |
| Over 100K tokens | $0.50 | $2.50 |

*Case 1: many short prompts.* Suppose a job sends 10,000 requests, each with 2,000 input tokens and 200 output tokens. Every prompt is under 100K tokens. The 20 million input tokens cost 20 × $0.10 = $2.00, and the 2 million output tokens cost 2 × $0.50 = $1.00, for a total of $3.00.

*Case 2: one long prompt.* Claude Haiku 5.5 has a context window of 1M tokens and can write up to 128K tokens of output, so a 400K-token prompt with a 4,000-token answer is within its limits. At the rates for prompts over 100K tokens, input costs 0.4 × $0.50 = $0.20 and output costs 0.004 × $2.50 = $0.01, which comes to $0.21.

*Comparing with Claude Haiku 4.5.* Anthropic says that Claude Haiku 5.5 is, on average, around 75% cheaper to run than Claude Haiku 4.5. It also tells developers moving from Claude Haiku 4.5 to expect the same text to use more tokens. Token counts recorded on the older model would therefore understate the inputs to these calculations, and a prompt that sat just under 100K tokens on Claude Haiku 4.5 is worth counting again.